Jonas built an internal dashboard that claims a colleague has a daily cap of $50,000. His integer parser also crashes on the value `"12050.5"`.

He is reading rows from the Claude API's List Effective Spend Limits endpoint (`GET /v1/organizations/spend_limits/effective`, Claude Enterprise organizations only, not Claude Console organizations). Monetary values there are strings rather than JSON numbers, expressed in the minor unit of `currency`, which is cents for USD:

```json
{
  "amount": "50000",
  "currency": "USD",
  "period": "daily",
  "period_to_date_spend": "12050.5"
}
```

This excerpt shows a daily limit of $500 and spend of $120.505. `amount` is a non-negative integer string, or `null` when no limit applies for that period. `period_to_date_spend` may carry fractional minor units up to three decimal places, because metered usage is not rounded to whole cents. It reads `"0"` when the spend reading is temporarily unavailable. Jonas should parse spend as a decimal and divide USD values by 100.